**Q: Claude Compliance API, file attached to a chat message. How do I download it?**

Send a GET request to the file's `/content` endpoint, filling in the file's ID for `claude_file_id`:

```
GET /v1/compliance/apps/chats/files/{claude_file_id}/content
```

This endpoint of the Claude Compliance API downloads the binary content of a file referenced in chat messages. The `/content` suffix matters. Without it, the same GET path retrieves only the file's metadata and no bytes. The download response also sets a `Content-MD5` header, encoded in base64 per RFC 1864, which is computed over the exact bytes that were served.